**Secrets-file secrets and Google Cloud ID tokens: when Anthropic can see them**

A secret from the self-hosted Agent Proxy's secrets file, or a Google Cloud ID token that the proxy creates, isn't sent to Anthropic, with three exceptions:

- The entry's `allowed_hosts` includes an Anthropic host.
- A service repeats the value in a response to the session.
- A call that uses the proxy's cloud identity returns the value to the session.

The last two matter because what a Claude Code session reads can reach Anthropic, for example in the session's transcript.